**Configuring a plugin's MCPB bundle at install time**

Some Claude Code plugins include an MCP server as an MCPB bundle file with `user_config` settings of its own. To set one of those from the shell, write the server name, a dot and the key, giving `--config` a key shaped like `<server>.<key>`; this needs Claude Code v2.1.285 or later. Pass a key that neither the plugin nor the server declares, and the warning reads `isn't declared in this plugin's userConfig or by its bundled MCP servers.` Bundles referenced by URL in the manifest go unread at install, which leaves their keys unlisted, and the warning says to use `/plugin` for them.